**Our pipeline is strictly sequential: step 2 needs the output of step 1, and so on. Would an orchestrator with workers in Claude Managed Agents cut the cost?**

Anthropic's measurements point the other way. For work that forms one dependent chain, the orchestrator's model running alone at lower effort came out ahead of orchestration in every case measured. The same held for work that fits in a single context and has no long cost tail. Those measurements were made on earlier Claude models, using DeepWideSearch and the harder BrowseComp set, and independent external work reports the same pattern.

For a sequential pipeline like yours, take the model you planned to use as the orchestrator, run it by itself at a lower effort level, and score that first.